# Briefing: what to have ready before deploying the claude-quickstarts Modal demo

**Purpose.** The demo in anthropics/claude-quickstarts runs managed-agent sessions in Modal Sandboxes. Deploying it needs local tools, resources on Anthropic's side, and three values in a Modal secret.

**Local tools.** Python 3.12, Modal (`pip install modal`, then `modal setup`), version 2.0 or later of the `ant` CLI, and `jq`. For authentication, either run `ant auth login` once or have `ANTHROPIC_API_KEY` exported in the shell.

**Resources on Anthropic's side.** Running `ant apply .` in `managed-agents/self-hosted-sandboxes/webhook-demo/` reads the agent from `agents/webhook-demo.md` and the environment from `environments/webhook-demo.yaml`. It displays the plan, creates both upon approval, and writes their IDs to `claude-lock.json`. The five webhook-started providers share this directory, so the command is run once no matter which of them is deployed.

**The Modal secret**, named `self-hosted-sandboxes-secrets`:

| Variable | Where the value comes from |
|---|---|
| `ANTHROPIC_ENVIRONMENT_ID` | The `env_...` ID in `claude-lock.json`, keyed by `./environments/webhook-demo.yaml` |
| `ANTHROPIC_ENVIRONMENT_KEY` | Minted in the Console: Environments -> the environment -> Keys |
| `ANTHROPIC_WEBHOOK_SECRET` | A placeholder at first, later the `whsec_...` value issued at webhook registration |

**Order of operations.** The secret is created twice. After the first creation, `modal deploy modal_sandbox_webhook.py` prints a `*.modal.run` URL. That URL is registered in the Console under Manage -> Webhooks for the event `session.status_run_started`, and the registration must be in the same workspace as the environment. The secret is then re-created with the issued `whsec_...` value and the `--force` flag. No second deploy follows, because secrets are read when a container starts.